Chats inside a Claude project on a Team or Enterprise plan stay unshared until their owner creates a link. What the link shows is a snapshot: every message sent up to the moment of sharing, artifacts included, while later messages are kept private by default. To produce it, the user clicks "Share" in the chat's upper right corner and then clicks "Share" in the pop-up that appears.